**Saw `at capacity` where I expected `relay authenticated`. Should I just rerun the check until it passes? I'm moving a Docker Compose MCP tunnel in Claude Enterprise to a new connect token.**

No. Running the check a second time is for empty output. `at capacity` in the second tunnel client's logs sends you straight to recovery, in the same shell:

1. Read `docker logs "$NEW"`, then remove the second client with `docker rm -f "$NEW"`.
2. If you can't correct the cause immediately, store the old token in `data/connect-token` again.
3. Follow the guidance titled "The tunnel is at capacity".
4. Repeat the switch from **Store the new token**.

The switch briefly runs a second tunnel client, so the tunnel must be below its tunnel client limit.